Using Claude Fable 5 or another Covered Model (a model requiring 30-day data retention) in Claude Code's terminal, in the Code tab of Claude Desktop, or in Cowork in Claude Desktop can fall under a signed Anthropic Business Associate Agreement (BAA). This takes a HIPAA-ready Claude Enterprise plan where requests from both products stay on standard retention. The setup that provides it is the HIPAA configuration, and it has to be applied to both Claude Code (local mode) and Cowork (local mode).